**Q: Moving a Claude app from Amazon Bedrock to Microsoft Foundry. Do we lose schema-enforced JSON, or is it only a beta there?**

You keep it, and it isn't a beta. Structured outputs, the Claude feature that constrains output to a JSON schema, has stable status on Microsoft Foundry, the same status it has on Amazon Bedrock. The platforms where it is stable are:

- Claude API
- Amazon Bedrock
- Amazon Bedrock (bedrock-runtime)
- Claude Platform on AWS
- Claude Models on Google Cloud (Anthropic managed)
- Claude Models on Google Cloud (Google managed)
- Microsoft Foundry

Both Google Cloud variants are covered, so the feature is also available if you later choose either the Anthropic managed or the Google managed option.